Self-delegation in Claude Managed Agents (beta) is switched on in the agent's own definition, and no orchestration code is needed: the coordinator receives delegation tools automatically and chooses when to use them. Three settings express it: a block type of `multiagent_20261001`, enabled `subagents` whose `predefined_agents` list holds `{"type": "self"}`, and enabled `workflows`. In Python, all three go into the `multiagent` argument of `client.beta.agents.create`.

```python
multiagent = {
    "type": "multiagent_20261001",
    "subagents": {"type": "enabled", "predefined_agents": [{"type": "self"}]},
    "workflows": {"type": "enabled"},
}

agent = client.beta.agents.create(
    name="Research assistant",
    model="claude-opus-5-6",
    system="Delegate each independent sub-question to a copy of yourself. Start a workflow run when dozens of sources need reading.",
    multiagent=multiagent,
)
```